**Falco, XVCL, Viceroy and Fastlike compared**

Of the six skills in Fastly's Fastly Agent Toolkit plugin, two concern the platform and its command line (Fastly platform knowledge and Fastly CLI operations), and four concern individual tools. Those four tools fall into two pairs, one for VCL code and one for Compute applications.

| Tool | Works on | What it does |
|---|---|---|
| Falco | VCL | Linting, testing, simulation and formatting |
| XVCL | VCL | Transpiles to VCL, with metaprogramming features like loops, constants and macros |
| Viceroy | Compute applications | Local WASM-based execution and testing for Rust projects |
| Fastlike | Compute applications | Go-based local execution |

Within the VCL pair, the two tools have different jobs. XVCL is a transpiler, meaning that it converts XVCL files into VCL, and it offers the author loops, constants and macros. Falco operates on VCL code: it lints that code, tests it, simulates it and formats it.

Both members of the Compute pair run Fastly Compute applications locally, and Fastly describes them in different terms. Viceroy is WASM-based, is described as serving Rust projects, and covers testing as well as execution. Fastlike is described as Go-based local Compute execution. The toolkit gives each of the four tools a skill of its own.